An engineering lead browsing the anthropics/claude-plugins-official repository on GitHub is looking for Anthropic's small browser tool for testing channels. He opens `/plugins`, the folder for internal plugins developed and maintained by Anthropic, and doesn't find it there.

The plugin he wants is fakechat, and it sits in `/external_plugins` instead. That folder holds two kinds of plugin. One kind is third-party plugins that were added before submissions moved to claude.ai/directory/manage. The other is Anthropic's channel plugins, of which there are four: Discord, fakechat, iMessage and Telegram. So the folder name doesn't mean fakechat comes from a third party; the repository's README lists it as one of Anthropic's own channel plugins. Its documentation is at `external_plugins/fakechat/README.md`.